**How do I know if the description on my Claude Code plugin skill is good enough?**

Compare it with the description-quality checks in the skill-development skill from Anthropic's plugin-dev toolkit. The `description` field in SKILL.md's frontmatter, together with `name`, determines when Claude will use the skill. The checklist requires that the description:

- uses third person, as in "This skill should be used when...";
- includes specific trigger phrases, meaning words users would actually say;
- lists concrete scenarios such as "create X" or "configure Y";
- is not vague or generic.

The pattern looks like this:

```yaml
description: This skill should be used when the user asks to "create X", "configure Y"...
```